Comparing two huge requests by eye is how a tram-timetable assistant's developer has been hunting a prompt-cache miss. The Claude API offers cache diagnostics, which names where two requests diverged with no payload logging needed.

Include a `diagnostics` object on every request. On the first, there is nothing to compare against:

```json
{"diagnostics": {"previous_message_id": null}}
```

On each later request, set `previous_message_id` to the `id` of the previous response. The answer comes back in the response's own `diagnostics` object, pointing to the spot where the requests stopped matching; Anthropic's Cache diagnostics page has its current shape.

Reach for this first when usage shows that `cache_read_input_tokens` is not dominating a warmed-up loop. Not every platform has the feature, and on those without it the fallback is to diff the request payloads.